"Moment curve for distinctness" is a pattern listed in the math-olympiad skill's `known_constructions.md` (anthropics/claude-plugins-official). The moment curve is `(1, t, t², ..., t^{k-1})`, a vector in ℝ^k for each parameter value t. Evaluating it at n distinct values yields n vectors of which any k are linearly independent, because the Vandermonde determinants involved are nonzero. The pattern is for problems that need n objects in ℝ^k where "any k are independent", or a similar genericity condition.